**Q: When Claude ranks trial sites through Medidata, what data is behind it? I need to explain this to my feasibility team.**

The Site Ranking service of the Medidata connector gives Claude access to three kinds of data:

1. Aggregated historical operational enrollment data
2. Population/country data
3. Standardized site data

Note the word "aggregated" for your team: the historical enrollment data that Claude reaches through this service is in aggregate form. Site Ranking takes inputs about your study, such as the planned phase and indication, and orders sites by predicted enrollment rate. The service is available only to subscribed customers of Medidata's Intelligent Trials/Study Feasibility application, and the subscription access must match the queries being run.